Once a Claude Managed Agents (beta) session reports `"status": "idle"`, fetching it returns the latest running totals for the whole session. Token counts arrive as `input_tokens`, `output_tokens`, `cache_read_input_tokens`, and `cache_creation`. Active time arrives as `active_seconds`, server tool requests as `server_tool_use`, and the tracked list cost as `list_cost`. The session object groups all of these in one field, named `usage` (`Usage` in the C# and Go SDKs).